# How to Run a First Session with the Account Intelligence Breakout

These steps cover a first run of the Account Intelligence Agent from Anthropic's agent-sdk-workshop repository (anthropics/agent-sdk-workshop). The breakout builds an agent that prepares an account executive (AE) for a renewal call by reviewing the account's usage, interaction history and risk signals and reporting what the AE will face.

**1. Start the breakout.**

```bash
./workshop breakout account-intelligence
```

**2. Read the starting system prompt.** Two parts of it matter for this session. It carries the instruction "don't just summarize the data, interpret it," and it contains an output template with the headings HEALTH/SIGNALS/RISKS/PLAY.

**3. Send the default test prompt.**

```text
Brief me on Pelledryn Data Sciences (A-2201) before Friday's renewal call
```

Keep the briefing that comes back, since it is the baseline for the last step.

**4. Try the other suggested prompts.** One asks for a ranking across accounts, and two target a single customer:

```text
Review all four accounts with upcoming renewals. Which needs attention first?
Is Azurite Clinical Networks (A-3340) salvageable or should we expect churn?
What's the upsell play for Glasswick Content Works (A-1908)?
```

Churn here means losing the customer, and an upsell play is a plan for expanding what the customer buys.

**5. Remove the output template and repeat.** Delete the HEALTH/SIGNALS/RISKS/PLAY template from the system prompt, send the Pelledryn prompt again, and set the new briefing beside the baseline. The workshop suggests this experiment to find out whether the output gets muddier without a fixed format. It poses this as an open question, so judge it from the two briefings you produced.